**`auto` is not a guarantee, and `strict` covers only the inputs**

`tool_choice` type `auto` lets Claude determine whether to call a tool in the Messages API. It is the type to use on models without forced calls, such as Claude Opus 5.6, together with a prompt that says when to use the tool. Claude Opus 5.6 might still answer without calling it, so inspect the response for a `tool_use` block. Strict tool use addresses a separate concern: `"strict": true` in the tool definition makes each completed call match the tool's `input_schema`.

```python
called = any(block.type == "tool_use" for block in response.content)
```